Admin API keys, sent elsewhere in the Claude Admin API through the `x-api-key` header, are not accepted by the Workload Identity Federation (WIF) management endpoints. The restriction covers service accounts, federation issuers and federation rules, and it applies to reads as well as writes. These endpoints take an OAuth bearer token that carries the `org:admin` scope.